**Model menu on Amazon Bedrock in Claude Code's VS Code new look**

The model menu in the "new look" of Claude Code's VS Code extension, an interface users can switch off with "Turn off new look…", was improved for Amazon Bedrock in release 2.1.334. Application inference profile ARNs, the identifiers of those profiles, appear in the menu as a model family or a short ID. The full ARN is still available in the tooltip.